**If I give Claude Duet for Mac a folder, can Claude edit my files? And does everything stay on my machine?**

No on both counts. Adding a folder in Settings > This Mac lets Claude search and read the files in it, even while your Mac is locked, but doesn't let Claude change them. It's designed to ask first unless "Always allow" is on.

Files Claude uses are processed on Anthropic's servers, and what it finds stays with your conversation even if you remove the folder. Computer use is separate: an app you let Claude control can change or delete files anywhere on your computer.